A hillclimb is a series of rounds in which a prompt or configuration is adjusted and re-scored against an eval. Claude Platform's eval health checklist notes what such a climb can deliver when the eval's baseline already scores about 95% or more: it will mostly move cost or latency, because the eval can no longer discriminate among top performers. The checklist still counts that outcome as useful. Its condition concerns timing, since the expectation should be stated in advance, before the climb begins.